# Post-Incident Review: A Usage Dashboard That Miscounted Fallback Turns

A team turned on server-side fallback, the Claude API beta (header `server-side-fallback-2026-07-01`) that retries a refused request on another model. Its per-model usage dashboard then drifted in four ways.

**Billed output was missing.** On non-streaming calls, the dashboard measured only what `content` held. When the first model refuses partway through a non-streaming request, the response drops that model's output, and the fallback model begins without it. The dropped output is still billed and still appears in `usage.iterations`, so the dashboard now reads that list. Resumable Messages, which this team doesn't enable, has different rules for which blocks remain in `content`.

**Streams were credited to the wrong model.** The collector took the name from `message_start`. After a refusal partway through a stream, the answering model is in the last `fallback` block's `to.model`, or in the `fallback_message` entry of the final `message_delta`. The values of `usage.service_tier`, `usage.inference_geo` and `usage.speed` originate in `message_start`, so the dashboard now labels them as belonging to the attempt that opened the stream.

**Entries were counted as models.** A fallback turn lists a `message` entry for each declining model and then `fallback_message`, but an attempt that runs server tools contributes several entries. The number of declining models on an answered turn now comes from the `fallback` blocks, which appear once per model that declined.

**Refusals were counted as rescues.** A `fallback_message` entry shows that a fallback model ran. When every model declines, the iterations look the same and `stop_reason` is `refusal`, so the collector checks both.

Turns answered by the requested model were unaffected: they have no `fallback` block and no `fallback_message` entry, and the top-level `model` names their author.